**Where in the Claude Console do I move a workspace off our own bucket?**

*I'm new to this admin role. One workspace stores its safeguards data in our bucket and I've been asked to move it. Which screen do I need?*

Open that workspace's Data retention page (https://platform.claude.com/data-controls/retention). For Enterprise Frontier Safeguards (EFS, in beta) customer-owned storage, you have three ways to go:

- Pick a different bucket under **Sealed Safety Data storage**. Speak with your Anthropic account team before doing this.
- Choose the **Anthropic managed** card.
- Choose the **Legacy ZDR** (Zero Data Retention) card, if it's listed.

Next, look at **Safety Case and Transcript storage**, which is a separate setting. If the old bucket still appears there, change it as well. Save when both are done, and repeat for every workspace that uses the bucket.